A weak result for display, social or PR under last-touch attribution is to be expected: that model assigns 100% of the credit to the final interaction, so awareness channels always look bad in it. The reverse holds for search and retargeting, the conversion channels, which always look bad when a first-touch model hands 100% to the opening interaction. These two biases sit beside a warning not to tune any one channel in isolation on single-touch numbers, in the attribution pitfalls of the performance-report skill, part of Anthropic's Marketing plugin in anthropics/knowledge-work-plugins.